Tomorrow morning, an associate named Kenji has a call with a former industry executive, followed by a conversation with one of the target company's customers. He wants sharp questions, some figures to compare answers against, and a sense of what should worry him.

In the Private Equity plugin for Claude, the dd-meeting-prep skill prepares users for due diligence ("dd") meetings. The plugin's listing names four kinds: management presentations, expert network calls, customer references, and advisor sessions. Kenji's two conversations fall under the second and third. The skill generates targeted question lists, benchmarks to reference, and red flags.

The plugin's slash command for this kind of work has a shorter name than the skill and is described as "Prep for a diligence meeting or expert call":

```
/dd-prep
```